Researchers at a soil lab start long analysis jobs through an AI application, then stare at a silent screen, unsure whether anything is happening. Their developer, Iván, has been telling them to check a separate log by hand.

Utility features in the data layer of the Model Context Protocol (MCP) address this. The data layer is MCP's JSON-RPC 2.0 based exchange protocol, and its utility features support additional capabilities such as notifications for real-time updates and progress tracking for long-running operations. Notifications can be used when no response is required. Iván's analysis program is an MCP server, a program that provides context to the MCP client inside the AI application. He can apply progress tracking to the lengthy jobs and use notifications to deliver updates in real time.